**Scope and traceability in Claude for Manufacturing**

Claude for Manufacturing's shared guidance, `absent-is-not-zero.md`, includes the instruction "Never narrow scope to make a number look better." It applies when traceability is incomplete, for example when no lot was recorded or no operation was stamped. In those cases skills in the Anthropic plugin are told that the suspect scope gets wider, not narrower, and that the output must say why it had to widen.